**Is there an audit trail of Anthropic employees looking at our data? I assumed it would stream in real time.**

There is a trail, called Access Transparency, but it isn't real time. It is a record of access to your data by Anthropic personnel, delivered through the Compliance API. Two delays apply. After Access Transparency is switched on, recording begins within 2 hours. After an access happens, the matching event reaches your Activity Feed within 2 business days.

Its scope is limited to what Access Transparency covers. One gap matters if you use Enterprise Frontier Safeguards (EFS, in beta): on Claude Platform, data held in customer-owned storage, meaning a bucket in your own cloud account, has no Access Transparency record.